`metadata.product` and `metadata.event_code` say where a mapped event came from and what kind of activity it was. For Anthropic Compliance API Security posture activities mapped to Open Cybersecurity Schema Framework (OCSF) 1.6.0, the product is constant, with vendor `Anthropic` and name `Compliance API`, and the event code is the activity's `type`, copied without changes.

```json
{
  "metadata": {
    "event_code": "org_security_control_attestation_updated",
    "product": { "vendor_name": "Anthropic", "name": "Compliance API" }
  }
}
```